**Bash mode (`!`) autocomplete in Claude Code**

Bash mode, marked by `!` in Claude Code, gained history-based autocomplete in version 2.1.14 on January 20, 2026. A user typed part of a command and pressed Tab, and Claude Code completed it. The completions were drawn from the user's bash command history, so commands that had been run before could be recalled from a partial entry.